Who controls how long a dynamic workflow run may last in Claude Managed Agents (beta)? The server sets a default of 24 hours, and the agent that starts the run can pick a shorter lifetime. Application code cannot set the value. Pausing the run, for example at the session budget, might not stop the lifetime from passing. Once a run outlives whichever lifetime applies, it ends with `result.error.type: "timeout_error"`.